**Q: Does it matter which folder I'm in when I check the tunnel client's logs? It's a Docker Compose install of a Claude Enterprise MCP tunnel, freshly pointed at our forward proxy, and I'm sitting in my home directory.**

Yes, change to the install's deployment directory first. The connection check is run from there:

```bash
docker compose logs tunnel-client | grep -E "relay authenticated|at capacity"
```

The command reads the `tunnel-client` log and keeps only two kinds of line. You want `relay authenticated` lines that list your route names, because that message shows that Anthropic accepted the connect token. You don't want any `at capacity` line. Once the output looks like that, go on to test the tunnel with a tool call.